Twenty items came back, yet Tomasz, who maintains internal tooling for a logistics company, knows that the warehouse team's Claude project holds about seventy attachments. He suspects his script is dropping results.

The number comes from a default. The Claude Compliance API's List project attachments endpoint takes an optional `limit` query parameter that sets the maximum number of results, and when it is omitted the value is 20. The parameter accepts a minimum of 1 and a maximum of 100. Setting it to 100 leaves room for all seventy:

```bash
curl "https://api.anthropic.com/v1/compliance/apps/projects/$PROJECT_ID/attachments?limit=100" \
    -H 'anthropic-version: 2026-10-21' \
    -H "Authorization: Bearer $ANTHROPIC_COMPLIANCE_API_KEY"
```

A project with more than 100 attachments needs further requests, passing each response's `next_page` value as the `page` query parameter.